**Side by side: the model check and the prefix check**

A `thinking` block that a client sends back to the Claude API carries a `signature`. Three things are recorded in it: the model that produced the block, the conversation record, and the previous thinking block. Preserved thinking, the reuse of earlier reasoning on later turns, depends on two tests applied to each replayed block.

| | Model check | Prefix check |
|---|---|---|
| Order | First | Second, after the model check |
| Question | Does the model now reading this block read blocks from the model that produced it? | Is the conversation before the block unchanged? |
| Passes when | The reader is the producing model, or one of a fixed set of other models | Nothing ahead of the block was edited |
| Effect of `prefix_mismatch_behavior: "error"` | None, since this check has no error setting | Edits become loud |

The last row is the one that developers tend to get wrong. Choosing `"error"` does not turn an unreadable block into a failed request. As of 2026-09-03, a block that the current model cannot read is dropped from that call and the request goes through. Claude Fable 5.1's blocks replayed to Claude Fable 5, for example, are left out and their tokens are not billed.

The third row explains why direction matters. Readability is a fixed relationship between particular models, and it is not symmetric: Claude Fable 5.1 reads thinking produced by Claude Opus 5 and Claude Fable 5, while neither of those two reads thinking produced by Claude Fable 5.1. The pairings are listed on Anthropic's Preserved thinking page under "Which model switches keep the reasoning on the Claude API", and that page carries the current rule.